A research agent gains a new citation tool midway through a long literature survey. It uses message threads, a beta Claude Messages API feature (header `message-threads-2026-08-12`) that stores the conversation briefly, so its developer starts a new thread with the full history and the longer tool list. The create request returns a 400.

A possible cause is the earlier reasoning in that history. On these models, changing `system` or `tools` makes the `thinking` and `redacted_thinking` blocks already in the conversation invalid, and the create request can return a 400:

- Claude Fable 5.2 and Claude Fable 5.1
- Claude Mythos 5.2 and Claude Mythos 5.1
- Claude Opus 5.6 and Claude Opus 5.5
- Claude Sonnet 5.6 and Claude Sonnet 5.5
- Claude Haiku 5.5

Leaving both block types out of the conversation it sends avoids that error.